**Session tool runner: three jobs it does and two it doesn't**

The session tool runner for Claude Managed Agents, reached through `client.beta.sessions.events.tool_runner` in the Anthropic Python SDK, runs the custom tool calls that are allowed, sends their results to the session, and reconnects. It does not send tool confirmations (`user.tool_confirmation` events) for paused calls, and it does not show the agent's messages. Because of those two gaps, the runner is meant to work beside an event loop that the developer writes, not in place of one.